`onRawDataFrameReceived`, in the Zoom plugin's `RawVideoCapture` example for the Zoom Video SDK, saves each YUV420 frame to disk. It returns on null data, locks a `std::mutex`, reads the dimensions so that it can detect a resolution change, computes plane sizes, and writes Y, U and V in that order to a file opened with `std::ios::binary`. An excerpt:

```cpp
if (!data) return;
std::lock_guard<std::mutex> lock(m_mutex);

int width = data->GetStreamWidth();
int height = data->GetStreamHeight();

size_t ySize = width * height;
size_t uvSize = ySize / 4;  // Quarter resolution

if (m_outputFile.is_open()) {
    m_outputFile.write(data->GetYBuffer(), ySize);
    m_outputFile.write(data->GetUBuffer(), uvSize);
    m_outputFile.write(data->GetVBuffer(), uvSize);
}
```